**Q: Before I show this to our marketing lead, I'd love to know what the finished product looks like. When the Brand Voice plugin generates guidelines from a pile of decks and calls, do I get a separate summary for each file?**

You get one unified set of guidelines. After the sources have been classified and analyzed, the `/brand-voice:generate-guidelines` command in Tribe AI's Brand Voice plugin for Claude Cowork synthesizes the findings from all of them together. The command names two components that these guidelines include. One is a "We Are / We Are Not" table, which sets what the brand is beside what it is not. The other is a tone-by-context matrix, which organizes tone according to the context of the communication.